**How long are claude.ai saves held back after a pipeline picks a version?**

They are held back until a person chooses a version in claude.ai or until a publish into the plugin succeeds. Before either occurs, saves in claude.ai have no influence on which version of the Claude Enterprise plugin members get. Reaching one of those points does not release the pin itself, which stays in place. The cause is that the pipeline's request, a successful `POST /v1/organizations/plugins/{plugin_id}` in the Plugins API, always sets the plugin's pin through the API.